**The 500-line and 300-line thresholds for skill files**

Two numbers guide how a skill's files are structured. A reference file longer than 300 lines counts as large and should have a table of contents. SKILL.md itself should stay below 500 lines, and an author nearing that mark is advised to introduce an additional layer of hierarchy and tell the model plainly where to follow up. Whenever SKILL.md points to another file, it should do so clearly and say when that file is worth reading. These recommendations belong to the skill writing guide of skill-creator, a skill in Anthropic's anthropics/claude-plugins-official repository.